Hana administers the laptops for a small development team and is writing the setup checklist for a new project. The team builds Model Context Protocol (MCP) servers in Python, so her draft lists only Python. She wants to be sure the developers can also open the browser tool they use to try out their servers.

Her checklist needs one more line: Node.js 22.19 or later. The tool in question is the MCP Inspector, which the Python MCP SDK launches with this command:

```bash
mcp dev mcp_server.py
```

That command now starts version 2 of the Inspector, and version 2 requires Node.js 22.19 or a newer release, even though the server code itself is Python. Hana should also note that each developer activates the project's Python environment before running `mcp dev`.